**Decision Guide: Examples or Retrieval for Consistent Claude Responses**

Two prompting techniques address different kinds of consistency in Claude's output. Decide whether the shape of the answers or the information behind them needs to stay fixed.

**The shape needs to stay fixed.** Constrain with examples, which means writing a sample of the output into the prompt for Claude to imitate. A report on competitors is a typical case. The filler text in the sample can also carry per-field directions. `<overview>A 50-word summary.</overview>` and `<strategy>A 30-word strategic response.</strategy>` each set a length, while `<strengths>- Bullet points</strengths>` asks for a list.

**The information needs to stay fixed.** Use retrieval, so that Claude's answers rest on a fixed information set. This approach fits work that requires consistent context, and chatbots and knowledge bases are the standard cases. Anthropic's IT support prompt supplies help entries and then instructs, "When helping users, always check the knowledge base first."

**Both need to stay fixed.** Pair retrieval with a set response format. The IT support prompt does so with a template that makes Claude report which entry it used:

```text
<response>
  <kb_entry>Knowledge base entry used</kb_entry>
  <answer>Your response</answer>
</response>
```

The sample reply to a question about reaching internal resources from home fills the first element with "2: Connect to VPN", the ID and title of the matching entry.

**The output is JSON that follows a schema.** Use structured outputs in place of these prompting techniques, unless you need more flexibility than a schema allows.